`usage` is the object that reports token usage in a streamed Claude API response, and it travels in the `message_delta` event, the event for message-level updates. In the raw Server-Sent Events (SSE) form that a client sees over HTTP without an SDK, `usage` is a sibling of `delta` at the top level of the JSON:

```
event: message_delta
data: {"type":"message_delta","delta":{"stop_reason":"end_turn"},"usage":{"output_tokens":12}}
```

In this example the count of output tokens is 12, read from `usage.output_tokens`.